Marisol maintains a billing service. For a week she has been copying functions into a chat window, reading the suggested fix, then retyping it into three files by hand. She wants something that works inside the project itself.

Claude Code fits that need. It is a coding agent that reads a repo, edits files and runs commands. She can use it as the "Code" tab in Claude Desktop, in her terminal, or through the extensions for VS Code and JetBrains IDEs such as IntelliJ and PyCharm. The extensions offer the same features, embedded in the editor instead of a separate terminal.

Chat in Claude, on the web, in Claude Desktop or on mobile, still has its place for conversations and one-off questions. Both tools use the same models underneath; what differs is the shape of the tool.